Proof that a memory survived its container comes from a second session: it asks the agent what it knows about the user's preferences, a brand-new container pulls down the store, and the answer is drawn from the stored memories. The server's copy can also be inspected directly with `ant beta:memory-stores:memories list --memory-store-id "$store" --view full`, where `$store` is the memory store ID. This is how the docker-memory demo in Anthropic's claude-quickstarts repository verifies persistence.